One small studio runs both a guitar tab library and a setlist planner, each registered as its own OAuth app. The developer hopes to recognize the same musician in both products by comparing the identifier from the Claude login, but the values never match.

That is how Sign in with Claude, a Beta Service that can change, assigns the `sub` claim in the ID token, the signed token that describes the user. A person's `sub` stays the same on every sign-in to one OAuth app, and each other app receives a different `sub` for that person. This applies even to a developer's own test and production apps.

Within each product, `sub` is still the right lookup key, rather than the email address. When an account already holds the incoming `sub`, the app starts its own session for that user.